An online coding school has created an agent session for each student exercise, and now its C# backend has to pass along what the student typed. The developer can't find a chat method on the session object.

Claude Managed Agents (beta) takes input as events. The C# SDK sends them with `client.Beta.Sessions.Events.Send`, whose `Events` list holds `BetaManagedAgentsEventParams` values from the `Anthropic.Models.Beta.Sessions.Events` namespace. The student's text goes in a `BetaManagedAgentsUserMessageEventParams`, with a text block as its content:

```csharp
using Anthropic.Models.Beta.Sessions.Events;

Task Send(BetaManagedAgentsEventParams e) =>
    client.Beta.Sessions.Events.Send(session.ID, new() { Events = [e] });

await Send(new BetaManagedAgentsUserMessageEventParams
{
    Content = [new BetaManagedAgentsTextBlock { Text = "Write a script that prints the first 20 primes" }],
});
```

The small `Send` helper also carries tool confirmations and custom tool results. Open the session's event stream through `WithRawResponse` before this call, since a stream delivers only later events.